**Four situations, four responses from `trade-study-report`**

The `trade-study-report` skill of the claude-for-manufacturing plugin (GitHub repository anthropics/claude-plugins-official) builds a trade study from a variant manifest, which consists of a header and one row per design variant. The manifest contract prescribes quite different handling for inputs that depart from a plain `generated` row produced through CAD.

| Situation | Effect on scoring | What the report says |
|---|---|---|
| `status` is `reused_existing` | Scored like `generated`, with `document_ref` being the existing document | That the variant was reused |
| `status` is `regeneration_failed` or `skipped` | Listed as an unevaluated option and kept out of the ranking | That the option was excluded |
| `source_ref` is absent on a row | That row is blocked | No score is given for the row |
| `base_model` and `cad_backend` are both null | Degrades silently | Nothing, as no comment is needed |

A reused variant is one whose document already existed and was measured instead of being created again, so it is ranked with the generated variants. Failed and skipped variants appear in the study without a rank, and the exclusion is stated openly.

The missing `source_ref` is the strictest case. That field says where a row's values came from, and it is the only entry in the contract's missing-behavior table that blocks. The contract requires each score to cite its source, which makes an unsourced property impossible to score.

The last case is the most lenient. A manifest with no base model and no CAD backend is a valid hand-authored manifest, the kind an engineer fills in without CAD, and the skill proceeds without remarking on it.